# Comparison: what the Claude Code 2.1.274 release changed on each surface

| Surface | New controls | Changed behavior |
|---|---|---|
| VS Code extension | `claudeCode.lockEditorGroups`; "Claude Code: Continue After Reload"; Memory and Instructions entries in the Customize menu | A step interrupted by a window reload is continued |
| Claude Code on the web | "Compare against" branch picker in a cloud session's diff view | Routines retry for up to 72 hours when the owner's GitHub connection is missing |
| Claude Tag | Guests setting on the Add channel and Add workspace forms | Slack progress checklist capped at 2,000 characters |
| Commands and messages | None for this change | "Cloud session" wording |

In VS Code, the Continue After Reload setting turns the continuation off, and `claudeCode.lockEditorGroups` stops Claude from locking the editor groups it opens in. The Memory entry shows the auto-memory toggles, saved memories and memory folders, while Instructions edits the CLAUDE.md files.

On the web, the picker allows a diff against any branch, where only the base branch was available before. A routine with a missing GitHub connection skips the run and retries, and it is no longer switched off at the first failed check.

For Claude Tag, the Guests setting in admin settings offers Inherit, Allow, Channel only or Restrict. Claude's live checklist in Slack is reposted at most every 15 minutes in busy threads.

As for wording, the GitHub line in `/status` reads "Cloud sessions", and `/web-setup`, `/ultrareview` and teleport messages say "cloud session" where they once said "Claude Code on the web".